A fragment of a response left behind by an unrecovered stop never earns a passing grade in an eval of a Claude application. The harness still treats the attempt as a graded outcome, not an error, and gives it a dedicated metric, following the pattern used for model refusals. This handling applies when the response ended with `schema_enforcement_failed` and the application failed to recover from that stop.